**My bill tracks averages, not medians. What did the elapsed-time prompt do to averages on Humanity's Last Exam?**

They dropped much further than the typical question did. With the "Time matters here" sentence and a clock such as `[elapsed 252s]`, a single Claude Opus 5.5 agent's average time fell 43% and its average cost 37%. The reason is that a few very long questions were cut short; the typical question took only 14% less time.

Whether accuracy suffered depends on the grader. The Claude Opus 5 judge found no clear change (0.9 points lower, 95% interval 2.5 lower to 0.7 higher). A second grader, Claude Opus 4.6, put the score 1.9 points lower (95% interval 0.2 to 3.7 lower).